Filling in a PDF form is a deterministic job, so Claude need not work out the code afresh on every pass. A PDF skill can include a form-filling script, and Claude can simply run it each time. Delba de Oliveira and Michael Segner use this case to show that executing a script costs less than reasoning step by step. Their resulting tip, to use scripts for deterministic work, appears among the token-management advice in the Claude Code article "Loop engineering: Getting started with loops" (June 30, 2026).